**Q: I'm planning study time for my team. How is Claude Academy's "AI capabilities and limitations" course laid out, and is it all reading?**

There are six sections:

1. Getting started: 3 lessons
2. Next Token Prediction: 2 lessons
3. Knowledge: 2 lessons
4. Working Memory: 2 lessons
5. Steerability: 2 lessons
6. Putting it all together and next steps: 3 lessons

The middle four sections each cover one of the properties that shape what a generative AI system can and can't do. It isn't only reading: each section pairs a short explanation with a hands-on exercise, so your team can feel where the edges are. The whole course takes about 3.5 hours and has one quiz.